# Postmortem: repeated and misplaced download events

**System:** an executor serving Claude's browser use tool (`browser_toolset_20260801`) through the Claude API. It reports downloads as entries in `state_changes`, the side-effect list inside a `browser_state` block.

**Background.** Three entry types exist, and each carries only its declared fields:

| `type` | Required | Optional |
| --- | --- | --- |
| `download_started` | `download_id`, `url` | none |
| `download_completed` | `download_id`, `url` | `path`, `size_bytes` |
| `download_failed` | `download_id`, `url` | `error` |

**Defect 1: progress echoes.** The executor resent `download_started` on every result until the file arrived. `state_changes` is not an inventory of active downloads, so each event goes out once. The fix sends the start on the result of the triggering click or navigation, stays silent while the transfer runs, and sends the completion on whichever later call is running at that moment. The application-assigned, non-empty `download_id` ties the two together.

**Defect 2: two entries for a small file.** A tiny file began and finished inside one click, and the executor listed both events. A block allows at most one entry per `download_id`, so only `download_completed` belongs there.

**Defect 3: cancellations dropped.** The team believed no type covered a canceled transfer. `download_failed` handles both cancellation and failure, with `error` filled in if the browser gives a reason:

```json
{
  "type": "download_failed",
  "download_id": "dl-2",
  "url": "https://example.com/reports/q3.csv"
}
```

**Defect 4: events on error results.** A download failed while a click on a stale element reference was also failing, and the executor attached `state_changes` to the `is_error: true` result. Error results carry no `browser_state` at all. The executor now holds such events in a queue and delivers them with the next successful result.